**I've always chained commands in wrapper variables. Can Claude Code's `processWrapper` value use a variable in the path, or run two commands separated by a semicolon?**

Neither works, because the value is an argument list and not a shell command. For both the `processWrapper` setting (Claude Code v2.1.210 or later) and `CLAUDE_CODE_PROCESS_WRAPPER` (v2.1.208 or later, ignored on Windows), there is no variable expansion and no globbing. An unquoted operator such as `;`, `|`, `&`, or `$(` is rejected as a configuration error, not reinterpreted.

With an unusable value, Claude Code refuses to start the affected process and reports the reason. Set the value to the launcher's absolute path, like `/opt/corp/launcher`, and put the setup steps inside that script, ahead of its final `exec "$@"`.